**How should I pin the `anthropic` Python SDK so I get 1.x but not 2.x? I install it with the Vertex extra, if that changes things.**

Choose the form that matches how your file already writes requirements:

| Style | Specifier |
|---|---|
| Range | `anthropic>=1,<2` |
| Compatible release | `anthropic~=1.0` |
| Poetry compatible release | `^1.0` |
| Exact pin | `anthropic==<latest 1.x>` |

For an exact pin, run `pip index versions anthropic` and fill in the newest 1.x release it lists.

The extra changes nothing. Extras, the bracketed optional installs, keep their names in 1.x: `anthropic[bedrock]`, `[vertex]` and `[aiohttp]` are all unchanged, so keep `[vertex]` and update only the version part. SDK 1.x also requires Python 3.10 or later.